The argument to `option.WithMaxRetries(n)` in the Anthropic Go SDK counts retries, and the first attempt is not part of that count. With no option set, the value is 2, so a Claude API request that keeps hitting a retryable error is attempted three times before the error comes back. Passing `0` switches retries off. Only certain errors qualify for a retry, and some create methods, such as `client.Beta.Agents.New()`, qualify in fewer cases than most methods do.

```go
client := anthropic.NewClient(
	option.WithMaxRetries(0), // default is 2
)
```